`github_repository` is the resource type that mounts a GitHub repository in a Claude Managed Agents session. The repository is cloned into the session container before the agent starts executing. In the Python SDK, the entry goes in `resources` on `client.beta.sessions.create`, with the repository `url`, an `authorization_token` and an optional `checkout`.

```python
import os

session = client.beta.sessions.create(
    agent=agent.id,
    environment_id=env_id,
    resources=[{
        "type": "github_repository",
        "url": "https://github.com/owner/repo",
        "authorization_token": os.environ["GITHUB_TOKEN"],
        "checkout": {"type": "branch", "name": "main"},
    }],
)
```